Prioritizing and planning are both done by dragging in the JIRA-like Canopy app: moving an unscheduled issue up or down changes its priority order, and dropping it into a sprint plans it. The drop targets are collapsible sections at the top for active and future sprints, each giving a date range, issue count, "X of Y" story points completed, an inline-editable name and "Start Sprint" / "Complete Sprint" actions. The Canopy build plan (`prompts/canopy/BUILD_PLAN.md`, in Anthropic's archived anthropics/riv2025-long-horizon-coding-agent-demo repository) specifies this as the sprint sections and Backlog section of its backlog view.